**Team plan. Share chats is on, and my Claude Science chat used no connectors. What else is needed to share it?**

If Claude ran code in the chat, **Share chats** alone isn't enough. On Team and Enterprise plans, all three of these settings must be on in **Organization settings > Data and privacy** (https://claude.ai/admin-settings/data-privacy-controls):

* **Share chats**
* **Share chats that use connectors**
* **Share cloud sessions**

The connector setting is required even when the chat used no connector at all, so your case still needs it.

Sending the chat to someone outside your organization takes a fourth setting, **Share chats externally**, which is off by default. An Owner controls which kinds of sharing are on for Team and Enterprise plans, so ask one to check these settings.